The `server_tool_use` and `tool_search_tool_result` blocks record a search made by the Claude API's tool search tool, the server-side tool that loads deferred tool definitions on demand. Both blocks belong in the next request exactly as received, as part of the unchanged assistant content. After them comes a user message holding the `tool_result` for whichever discovered tool Claude called. The `tools` array stays the same too: the search tool and every deferred definition. The search call's `srvtoolu_...` ID must not get a `tool_result`, because the API rejects a request that contains one.